# Review: Two Draft Instructions for Claude Tag

An engineer drafted two messages for Claude Tag in the team's on-call channel and asked a colleague to review them before sending.

**Draft 1, the on-call job**

```
@Claude Investigate paging alerts in this channel and propose fixes.
```

The reviewer's comments:

- The draft is meant as a standing responsibility, a job given to Claude once. Send it as a new message in the on-call channel. Claude saves it for the channel and investigates each paging alert that tags it afterward, so whatever is missing here is missing for later alerts too.
- It never says who to mention when something breaks.
- It should state that Claude waits for a person's approval before a rollback.
- The runbook and owner list are not in this channel yet, so link them. Had they already been there, the links could be left out.

Revised:

```
@Claude As a standing responsibility, investigate each paging alert that tags
you here. When something breaks, mention whoever is on call. Do not roll back
until a person approves. Runbook: <link>. Owner list: <link>.
```

**Draft 2, the weekly handoff**

```
@Claude Post the on-call handoff every Monday at 9:00.
```

The reviewer agreed that a routine, which Claude runs on a schedule, is the right tool. Claude builds the handoff from the week's alert threads in the channel, and the incoming engineer learns what happened and what is still open. One thing was missing: the message needs a time zone.

Revised:

```
@Claude Every Monday at 9:00 UTC, post the on-call handoff from this week's
alert threads, covering what happened and what is still open.
```